**I retagged a project from one team to another, and the report still lists usage under the old team. Did the update silently fail?**

Not necessarily. With Claude project tags (beta), a report can show the previous value, or no value, after a recent change. If you changed the tag recently, check the report again later.

If the change isn't recent, work through three causes:

1. The usage came before the tag.
2. The usage has no project.
3. The project was upgraded.

For a retagged project like yours, a practical first step is to compare when the usage happened with when you set the new value. Then confirm that the usage has a project at all, and find out whether the project was upgraded.